# Worked example: sizing Claude apps gateway sign-in limits for 10,000 developers

The Claude apps gateway counts sign-in activity per client IP address. By default, one address may start 30 sign-ins (`rate_limits.device_authorization`) and submit 10 codes (`rate_limits.device_verify`) in each 10 minutes. Those numbers suit a small team.

**Situation.** A company has 10,000 developers whose traffic leaves through 4 egress addresses. They will sign in evenly over an hour.

**Step 1: developers per address.** Divide the developers by the shared egress addresses: 10,000 / 4 = 2,500.

**Step 2: sign-ins per window.** The window is `window_seconds`, 10 minutes by default. An hour holds six windows, so about 420 developers on each address sign in during one of them.

**Step 3: double it.** The doubling covers retries and people who sign in to both Claude Code and Claude Desktop. Twice 420 is 840, which rounds up to 1,000.

The result goes in `gateway.yaml`:

```yaml
rate_limits:
  device_authorization: { max: 1000, window_seconds: 600 }
  device_verify: { max: 1000, window_seconds: 600 }
```

**Is 1,000 safe for `device_verify`?** That limit is the control that prevents one person from guessing another developer's sign-in code, so keep it no higher than the estimate requires. At 1,000 per 10 minutes guessing is still impractical: a code has 8 characters drawn from a 20-character alphabet, and it expires after 10 minutes.